A white-label homework-planner is deployed to clients on five platforms, all using Claude Fable 5.1. It sometimes rewrites earlier turns when a due date changes, and the lead developer would like explicit control over how the model's earlier reasoning is treated, using one approach everywhere.

The behavior involved is "preserved thinking": on Claude Fable 5.1, editing earlier turns invalidates thinking blocks. Opt-in controls for it exist as a beta, available on four platforms:

- the Claude API
- Claude Platform on AWS
- Bedrock
- Vertex

Foundry is the gap, because availability of the beta there is unconfirmed. The developer can opt in for clients on the four listed platforms, remembering that it is a beta. The Foundry build should not depend on the controls until support is confirmed, and can send date changes as new messages instead.